**Platform-stated details can be replaced but not cleared**

A platform can tell the Claude API things about the entity behind a user profile, such as its account status, and later overwrite them one field at a time while unsent fields keep their values. Erasing is not possible: a value that has been set stays set, and sending `null` is refused. These rules govern `external_user_details`, of type `BetaUserProfileExternalUserDetailsParams`, in the beta Update User Profile request (`POST /v1/user_profiles/{user_profile_id}`). Requests that use either legacy beta header, `user-profiles-2026-08-18` or `user-profiles-2026-03-24`, cannot include the parameter.